**Which columns does the settings table need?**

Designing the database for a beekeeping logbook app, a developer needs to record which Claude assistant handles hive-inspection summaries. He is unsure whether one identifier is enough to start a run later.

In Claude Managed Agents, `client.beta.agents.create` returns a reusable, versioned object with both `id` and `version`. A session, one run of that agent, accepts either of two references in the Python SDK. With `client = anthropic.Anthropic()` and with `agent` and `environment` already created:

```python
# ID alone
session = client.beta.sessions.create(
    agent=agent.id,
    environment_id=environment.id,
    async_tools={"type": "enabled"},
)

# ID plus version
session = client.beta.sessions.create(
    agent={"type": "agent", "id": agent.id, "version": agent.version},
    environment_id=environment.id,
    async_tools={"type": "enabled"},
)
```

The first form requires storing only the ID. The second names a version too, so his table needs a column for `agent.version` if he chooses it.